Priya runs infrastructure for a logistics company whose Claude Code sessions need to call an internal shipping API. All her other tokens live on machines her team operates, and she would like this one to stay there too instead of being pasted into a settings page on claude.ai.

Her company runs the self-hosted Agent Proxy, so a secret reference fits. It is an optional way to keep a credential's value on the proxy's side rather than in claude.ai. The credential saved in claude.ai contains only `secret:<id>`, where the id names an entry in the proxy's secrets file. That entry names a source for the value, such as a file on the proxy's machine, and the proxy reads the value from there. For an entry called `example-api-token`, claude.ai stores just `secret:example-api-token`, while the token itself stays with the proxy.